**I turned on prompt logging in Claude Code and never touched anything about responses, but response text is appearing in our events. How do I keep prompts only?**

You hit a fallback. Claude Code's OpenTelemetry export records only response length by default, and `OTEL_LOG_ASSISTANT_RESPONSES=1` adds the text. When that variable is unset, Claude Code uses `OTEL_LOG_USER_PROMPTS` in its place. Set it explicitly:

```bash
export OTEL_LOG_USER_PROMPTS=1
export OTEL_LOG_ASSISTANT_RESPONSES=0
```

This gives you prompts without responses in events. One exception remains under detailed beta tracing: the `claude_code.llm_request` span still carries model output in `response.model_output`, because that attribute follows `OTEL_LOG_USER_PROMPTS` and not `OTEL_LOG_ASSISTANT_RESPONSES`. Response text goes only to the OTel endpoint you configure, never to Anthropic.